# How to change or remove the schedule of a Managed Agents deployment

A Claude Managed Agents deployment binds an agent to an environment, credentials and initial events so that it can run on its own. A schedule is the optional part of that configuration. These steps set or remove it with the Claude API's beta Update Deployment endpoint, `POST /v1/deployments/{deployment_id}`.

**1. Identify the deployment.** Put its ID in `$DEPLOYMENT_ID`; this value fills the `deployment_id` path parameter.

**2. Send the new cron schedule.** This request sets 9:00 on weekdays, Los Angeles time:

```bash
curl https://api.anthropic.com/v1/deployments/$DEPLOYMENT_ID \
    -H 'Content-Type: application/json' \
    -H 'anthropic-version: 2026-10-21' \
    -H 'anthropic-beta: managed-agents-2026-04-01' \
    -H "Authorization: Bearer $ANTHROPIC_API_KEY" \
    -d '{
          "schedule": {
            "expression": "0 9 * * 1-5",
            "timezone": "America/Los_Angeles",
            "type": "cron"
          }
        }'
```

The `schedule` value is a full replacement. Whatever schedule existed before is swapped for the object sent, so write out the complete schedule each time.

**3. Check the response.** The endpoint answers with the updated `BetaManagedAgentsDeployment` object. In Anthropic's example response, the schedule carries two fields that the request did not send, `last_run_at` and `upcoming_runs_at`:

```json
{
  "expression": "0 9 * * 1-5",
  "timezone": "America/Los_Angeles",
  "type": "cron",
  "last_run_at": "2026-03-16T16:00:09Z",
  "upcoming_runs_at": ["2026-03-17T16:00:00Z", "2026-03-18T16:00:00Z"]
}
```

Reading `upcoming_runs_at` confirms that the expression and time zone produce the intended times.

**4. To stop scheduled runs, send null.** Use the same command with this body:

```json
{"schedule": null}
```

The schedule is cleared and the deployment reverts to manual-only. A body that omits `schedule` does not have this effect, because omission keeps the current schedule.